An academic support instructor is preparing a handout for graduating students, who keep asking where to check which bar exam their state gives and what it covers.

The `bar-prep-questions` skill in the law-student plugin of Anthropic's claude-for-legal repository sends students to one authority for this: the NCBE, developer of the NextGen Bar Exam. It lists these addresses:

- Exam format by jurisdiction, including whether a state has moved to NextGen: https://www.ncbex.org/ under "Exams", then jurisdiction information
- NextGen subject outline: https://www.ncbex.org/exams/nextgen
- Traditional Uniform Bar Exam (UBE) subjects, MBE part: https://www.ncbex.org/exams/mbe
- Traditional UBE subjects, MEE part: https://www.ncbex.org/exams/mee

The first address settles which exam a student is sitting, and the others give the subjects for that exam. The check matters because the NextGen and the traditional UBE test materially different subjects.